Two keys live in the `.env` file of an engineer making a hiking-trail conditions bot, and she is about to give the `ant` CLI the one that begins with `sk-ant-`. For a self-hosted Claude Managed Agents Compose stack, that is the wrong one.

The keys have separate jobs. The server uses the Claude API key for its model calls. Applications that call the server, `ant` among them, send the server API key, which `.env` stores as `CMA_SERVER__API_KEY`. The CLI reads that value from a variable named `ANTHROPIC_API_KEY`, so she sets it up like this in the `compose` directory:

```bash
export ANTHROPIC_BASE_URL=http://127.0.0.1:8400
export ANTHROPIC_API_KEY=$(grep '^CMA_SERVER__API_KEY=' .env | cut -d= -f2)
```

She runs these lines in a second terminal that she never uses for `docker compose up`. Otherwise Compose would pass the variables to the server, which would then call itself and not the Claude API.